Before rolling Claude Code out to forty developers, IT administrator Graham wants a plain inventory of what it can do out of the box.

Claude Code's built-in tools, the means by which Claude acts, generally fall into five categories:

- **File operations:** read files, edit code, create new files, rename and reorganize.
- **Search:** find files by pattern, search content with regex, explore codebases.
- **Execution:** run shell commands, start servers, run tests, use git.
- **Web:** search the web, fetch documentation, look up error messages.
- **Code intelligence:** see type errors and warnings after edits, jump to definitions, find references. This category requires code intelligence plugins.

These are the primary capabilities, and Graham should note that the list is not complete. Claude Code also has tools for spawning subagents, which take on delegated work, for asking the user questions and for other orchestration tasks.